# Briefing: Troubleshooting Guidance for scANVI Reference Mapping in the Bio-Research Plugin

**What it is.** Anthropic's bio-research plugin, published in the `anthropics/knowledge-work-plugins` GitHub repository, includes an scvi-tools skill. One of the skill's reference files, `label_transfer.md`, explains how to use scANVI to carry cell type annotations from a reference atlas over to query data, meaning new cells that have not been annotated. Near its end is a troubleshooting table that pairs each of four issues with a cause and a solution. The issues are many low-confidence predictions, wrong predictions, gene mismatch, and the same prediction for all cells.

**When the genes don't line up.** A gene mismatch between reference and query arises, according to the table, because the two datasets name their genes differently. Converting gene IDs is the listed solution.

**When the labels are wrong.** The file explains wrong cell type predictions with the cause "Reference doesn't match tissue". An analyst who sees this problem should switch to a reference appropriate for the tissue that the query comes from.

**When every cell gets one label.** For a run in which scANVI assigns an identical prediction to all query cells, the cause given is "Query too different". The file's solution is "Check data quality, try different reference".

**What the fixes act on.** The gene mismatch fix changes the gene identifiers. The fix for wrong predictions changes the reference, and the fix for identical predictions combines a look at data quality with trying another reference.